**Why Claude Code metrics can be on with a third-party provider**

Usage metrics in Claude Code normally start disabled on Amazon Bedrock, Microsoft Foundry, Claude Platform on AWS and Google Cloud's Agent Platform. In one case they start enabled, while error reports and `/feedback` reports keep their default of off. That case arises when the host platform has set `CLAUDE_CODE_PROVIDER_MANAGED_BY_HOST`. Metrics then follow the usual opt-out, so `DISABLE_TELEMETRY=1` turns them off.